Each time Ingrid, a data analyst, wants one of her connected apps on screen in Claude, she types a throwaway question just to make it appear. A supported interactive connector (a connector that shows a live app in Claude) can be opened from Claude's navigation without asking Claude first.

If Ingrid sees her library in the sidebar, she opens it and selects "Artifacts" if there are tabs. She then selects the connector's tile. If it has no tile, she clicks "New" in the top right, then "More templates" or "More," and selects the connector. With it open full page, she can work in it herself or ask Claude about it in the box at the bottom.

Opening connectors this way is rolling out on the web and in Claude Desktop to accounts with the new Claude experience. It isn't available on Claude Mobile yet.